Debugging a Claude Opus 5.6 tool loop is easier when the reasoning after each result can be read. That reasoning arrives as thinking blocks, and it can sit at the start of the response to a request carrying a tool result, so every response in the loop deserves inspection, not just the first. In the Python SDK, the Messages API setting that exposes this interleaved thinking is `display` set to `"summarized"` under adaptive thinking:

```python
client = anthropic.Anthropic()

response = client.messages.create(
    model="claude-opus-5-6",
    max_tokens=16000,
    thinking={"type": "adaptive", "display": "summarized"},
    tools=tools,
    messages=messages,
)
```

Here `tools` and `messages` hold the application's tool definitions and conversation.